**Reading times in a Code Artifacts listing**

A value like `2025-03-14T09:05:17.456789Z` has six fractional digits for microseconds and a trailing `Z` for UTC. That is how times look in the example response that the Claude Compliance API gives for `GET /v1/compliance/apps/code/artifacts`. A parser for these results should accept that precision and also handle null. In List Code Artifacts, the format applies to the Artifact's last update time, held in `updated_at`, and to the publish time of each version, held in `created_at` within `versions`.